Ingrid's inventory agent gets through its first request, but the request that returns a tool's result goes out without the credentials she supplied. She had passed them, along with her MCP servers, as arguments to one earlier call on a message thread.

Message threads are a beta feature of the Anthropic Python SDK that keeps a conversation on the server. A tool runner, the helper that runs the tool loop, sends tool results without an earlier call's arguments, so values given to a single call are missing from those requests.

Anyone who uses a tool runner, or who might resume a stopped reply by hand, should set credentials and MCP servers on the thread or the runner, not per call. For `thread.tool_runner()` the rule is more specific: MCP servers go on the thread, and the runner's request options are passed again each time it is called.